Reading her proxy logs, a site reliability engineer named Noor notices that when Claude Code is asked to open a documentation page, a call to `api.anthropic.com` goes out first. She wants to know what that extra call is and whether it carries the whole address.

The call is the WebFetch domain safety check. WebFetch is the Claude Code tool that retrieves URLs, and before it fetches one, it sends the requested hostname to `api.anthropic.com` to be compared against a safety blocklist that Anthropic maintains. The hostname is all that is sent. The full URL, the path and the page contents are not included. For `https://docs.example.com/guide/setup`, the check transmits `docs.example.com` and leaves out `/guide/setup`. The check is on by default with every model provider and is unaffected by `CLAUDE_CODE_DISABLE_NONESSENTIAL_TRAFFIC`. Its own opt-out is `skipWebFetchPreflight: true` in settings.